**Question from a beginner:** I want to send Claude Haiku 5.5 some screenshots plus a very long log file, and ideally get a picture back with the problem circled. Is that possible, and what size limits will I hit?

**Answer:** Sending both is supported; getting a picture back is not. Claude Haiku 5.5 accepts text and images as input, and its output is text only, so ask it to describe the problem in words.

Two limits matter for size. The context window, which is the span of tokens the model works with in a request, is 1M tokens. The max output, meaning the longest response it can generate, is 128K tokens. That 128K figure is the limit on the synchronous Messages API.